From a café, the developer of a surf school's lesson-booking assistant on Claude is about to create the school's own encryption key. The Azure vault refuses traffic by default and lists only the office network.

For customer-managed encryption keys (CMEK) with Claude, an Azure Key Vault whose network default action (`properties.networkAcls.defaultAction`) is `"Deny"` is acceptable, provided two parties can get through. The first is Anthropic: its outbound IP addresses must appear in the vault's `ipRules`. The second is whoever runs the setup, because the `az keyvault key` commands, such as `az keyvault key create`, must be run from an address the vault allows. So the developer should add Anthropic's addresses to `ipRules` and run the key commands from the office. Public network access must still be `"Enabled"`, as private endpoints aren't supported.